Working out later why an MCP request was stopped is easier with a record, and a person using an application benefits from seeing that a stop was requested. Version 2026-07-28 of the Model Context Protocol (MCP) covers both with SHOULD-level advice. An application's UI shows when cancellation has been requested, and each party, client and server, logs the cancellation reason for debugging. That reason travels in the optional `reason` param of `notifications/cancelled`.